**OpenTelemetry spans in the Anthropic Python SDK**

OpenTelemetry spans are emitted by the Anthropic Python SDK for four kinds of activity: Messages API requests, streams, tool-runner loops and Claude Managed Agents sessions. The October 2026 Claude Cookbook recipe "Trace Claude API requests and Managed Agents sessions with OpenTelemetry" reads these spans attribute by attribute and then exports them to an OTLP (OpenTelemetry Protocol) backend. It also adds a Console destination, which makes the Claude API's server-side spans join the same trace as the SDK's spans.